Consider an agent on the Claude API that adds a tool halfway through a conversation, or a chat app that lets users fix an old message. Either edit, like a change to the system prompt, can invalidate the reasoning blocks that come later in the conversation. Not every edit does so. Those blocks are thinking blocks, and the topic that covers which edits are safe is preserved thinking.